**manage-poptin-email-campaigns**

`manage-poptin-email-campaigns` is the email campaign skill in the Poptin plugin for Claude, listed in the Claude marketplace as "Email Marketing & Pop Ups - Poptin". It creates, edits and designs Poptin email campaigns and reviews whether they are ready to launch. The skill sends approved tests, sends or schedules campaigns with confirmation, and manages existing campaigns. It is intended for campaign work, not popup design.